A freelance web developer named Ines has never picked a model in Claude Code on her Max plan. She expected Opus 5.6, but `/status` in a new session shows Opus 5.5, and she wonders whether her account was downgraded.

Claude Code's `default` alias picks a model based on account type and provider. For Pro, Max, Ultra, Team, and Anthropic API accounts the default is Opus 5.6. On Enterprise it is Opus 5.6 if the organization allows it, and otherwise Opus 5.5 or another allowed model.

One exception fits Ines's case: on the Anthropic API, including subscription plans, new sessions that default to Opus 5.6 can start on Opus 5.5 if fast mode is on. She should check whether fast mode is on, and she can run `/model` to change models. For Enterprise members, an organization default model set by an admin replaces the account-type default.